**The background service stops when the terminal closes**

On Windows, a Claude Code background service that ends along with its terminal points to how it was launched. Claude Code starts this service, which hosts background sessions, directly when no PowerShell can run, and the shutdown on close shows that it was started that way. For the service to last beyond the terminal, PowerShell has to be usable, which means installing PowerShell 7 or having an administrator unblock PowerShell.